# Briefing: the opening blocks of the k12-check-for-understanding teacher guide

**Layout.** In the `k12-check-for-understanding` skill from Anthropic's `anthropics/k12-teacher-skills` repository, the teacher guide for a math check has a set sequence. A heading comes first, then the meta block, the Focus callout and the "Progression & coherence context" callout. The items follow, each with a "Correct answer & interpretation guide", and a "What to look for across responses" box closes the file.

**Meta block.** Six label and value rows appear in this order, with contents governed by the skill's `references/math.md`:

1. Standard: the CCSS code and the verbatim standard language from the retrieval
2. Grade
3. Rigor: Conceptual, Procedural, Application or Mixed
4. Learning goal
5. Prerequisite standards: 1–3 codes, each with a short gist
6. Leads to: 1–2 codes

**Learning goal.** Claude is told to write two sentences of one thought each, under about 30 words. The first begins "Students can …" and is scoped to the confirmed focus. The second says how that ability shows up in these items. The form "students understand [standard]" is ruled out.

**Focus.** Three or four short sentences, with students as the subject, cover what students do in a teacher's words, the constraints of the confirmed focus and why this focus now. The constraints (number range, denominator set, operation, representational form) get their own sentence. The callout states mathematics and leaves out how the focus was settled.

**Progression & coherence context.** In 2–3 sentences, this callout names the prerequisite understanding that the check assumes, what is distinctive about the standard's demand at this grade, and how that determines whether a response routes to prior-grade or on-grade work.